A manufacturing site lead wants to add AI-based software to a regulated production process, where staff keep and sign their records electronically. She asks which rules the software has to satisfy.

Anthropic's Enterprise AI Transformation Guide for Life Sciences names two. Software that supports regulated development and manufacturing must meet Good Practice (GxP) expectations. For electronic records and signatures, it must also meet 21 CFR Part 11.

The guide translates these into three practical requirements: validated systems, controlled changes and complete audit trails. It tells organizations to build for them from the start. The site lead's software falls under both sets of rules, so she would plan for validating the system, controlling changes to it and keeping a complete audit trail before it goes into use.